Shutting off all writes under `/v1/environments` on Claude Platform on AWS takes more than denying the common verbs in AWS IAM. Archiving an environment survives a deny on `aws-external-anthropic:Delete*`, because it is a separate action, `ArchiveEnvironment`. Worker writes to work items survive even a combined deny on `Create*`, `Update*`, `Delete*`, and `Archive*`, since their action name starts with a different verb: `ProcessEnvironmentWork`. The complete set to deny is `CreateEnvironment`, `UpdateEnvironment`, `ArchiveEnvironment`, `DeleteEnvironment`, and `ProcessEnvironmentWork`.